**The `AskUserQuestion` tool**

`AskUserQuestion` is the built-in Claude Code tool that Claude uses to put multiple-choice questions to you. Claude calls it when it needs a decision or a clarification, for instance to gather requirements or resolve an ambiguity. You can answer in two ways: pick one of the offered options, or use the `Other` row to type a reply in your own words.